Kwame, a graduate student, did the sensible thing and moved his Claude credential out of his analysis code into a separate `.env` file. Now he is about to commit everything in the project folder to git and publish it alongside his thesis.

Moving the key was only half of the job. Anyone who stores secrets locally with dotenv, the approach that loads settings from `.env` files, must add those files to the source control ignore file. For git, that file is `.gitignore`, and the entry is one line:

```
.env
```

Without it, Kwame could inadvertently distribute his Claude API key publicly along with the code, and whoever used it would incur charges on his Claude Console account. Other source control systems have their own ignore file, and the same requirement applies. In cloud environments, encrypted secret storage is preferable to dotenv files.